A data engineer named Kofi organizes his work into a Claude Code project and notices that its cloud threads begin without the Python packages his pipeline needs. He committed a startup command to the repository weeks ago and expected it to run here too.

That command is a SessionStart hook, something Claude Code executes after launching, and it lives in the repository's `.claude/settings.json`. Cloud threads in a project don't run hooks from that file.

What replaces it depends on who hosts the environment. If it is Anthropic-hosted, Kofi puts the install commands in a setup script, which runs before Claude Code launches and is configured in the environment dialog at claude.ai/code. If it is self-hosted, meaning it runs on his organization's own infrastructure, the install belongs in a hook in the runner host's settings.